**Does Carta Healthcare's Lighthouse show where its answers come from? I understand it cites the chart directly.**

That understanding is correct. Lighthouse is Carta Healthcare's platform for clinical registry abstraction, meaning the extraction of answers that registries need from medical records, and Claude serves as its AI engine. According to Anthropic's case study on Carta, Claude interprets both structured and unstructured medical data semantically and uses the clinical context to formulate answers, provide justifications and surface direct citations from the medical records. The case study also says the system can find evidence that is easy to miss in manual review, for example documentation buried deep in a chart or originating from encounters years earlier.